Whether an IP agreement needs a moral rights waiver or a non-assertion covenant depends on jurisdiction: it matters if the governing law, or a counterparty's location, is one that recognizes moral rights. Those jurisdictions include EU member states, Canada and many others, while recognition in the US is a narrow version for visual art. That is the position stated by `ip-clause-review`, the clause review skill in the `ip-legal` plugin of Anthropic's claude-for-legal repository.